Does the Claude API's beta SDK tool runner force Zod on TypeScript code or Pydantic on Python code? It does not, and believing so is a misconception that pushes developers into hand-written loops without need. Outside those two languages, plain structs, maps or classes describe the tools. Within them, a tool whose inputs are written as raw JSON Schema can be passed through `betaTool()` in TypeScript or `@beta_tool` in Python.